Ingrid converted a paper equipment-inspection checklist into a pop-up form for a factory's connector. It has 80 items. Inspectors who use it in a Claude chat report either no form at all or a form whose last items are missing.

Her form is an MCP elicitation form: a remote MCP server sends a schema during a tool call, and Claude builds a form from it for the person to fill in. In a Claude chat conversation, on specification version 2026-07-28, a form should keep to 64 fields. With more, Claude can refuse the form or drop the extra fields, which matches both symptoms.

Splitting the checklist into two forms of 40 fields fits the limit. Ingrid should validate every answer on her server, and she should keep in mind that 90 seconds is the time to plan for an answer in chat, which favors shorter forms.